**I set `limit=100` on `/v1/organizations/analytics/cost` and got more than 100 rows back. Is `limit` counting days or something?**

It counts rows, with one exception that probably explains your result. On Anthropic's Usage and Cost Analytics endpoints (beta), `limit` defaults to 20 rows and can go up to 1,000. When you split `/cost` by `cost_type` or `token_type`, the split adds extra rows, and those extra rows don't count toward `limit`. A page can therefore be longer than the number you asked for.

If you were thinking of time buckets, that's how the legacy Admin API reports work: `limit` on `usage_report/messages` and `cost_report` counts buckets. On the analytics endpoints, don't size buffers on the assumption that a split `/cost` page holds at most `limit` rows.